A backend developer has an MCP server that connects to Claude Code without trouble, but she wants it to push deployment alerts into the session, and Claude Code isn't listening for them. What she needs is a channel, a research preview feature, and one constructor field makes her server into one. With the `@modelcontextprotocol/sdk` package in TypeScript:

```ts
import { Server } from '@modelcontextprotocol/sdk/server/index.js'

const mcp = new Server(
  { name: 'webhook', version: '0.0.1' },
  { capabilities: { experimental: { 'claude/channel': {} } } },
)
```

`capabilities.experimental['claude/channel']` is required and is always `{}`. Its presence makes Claude Code register the notification listener. This key and the optional `capabilities.experimental['claude/channel/permission']` are the channel-specific additions, whereas `instructions` and `capabilities.tools` are standard MCP. During the preview she loads the custom channel with `--dangerously-load-development-channels`.